A crossword publisher's clue-writing agents were defined without saying how much work the model should put in. Rather than edit each agent, the developer wants one fallback on the self-hosted Claude Managed Agents server.

The fallback is `effort_default`, a field of the model's entry in the file-only `models.settings` map. A session whose agent names no effort level uses it. The value must appear in `effort_levels`, the list of levels that the model accepts, chosen from `low`, `medium`, `high`, `xhigh`, and `max`.

```yaml
models:
  settings:
    clue-model:
      fast_supported: false
      effort_supported: true
      effort_levels: [medium, high, xhigh]
      effort_default: high
```

Because this entry sets `effort_supported: true`, `effort_levels` is required if the model has no built-in levels, and `effort_default` is required if it has no built-in default. Here `low` would be an invalid default, since the list omits it.